Joaquín is the on-call engineer at a logistics firm, and he has inherited a mixed set of monitors. Some watch APIs, some run in a browser, some watch URLs, and a few are heartbeats. He wonders whether one skill for his AI coding agent applies to all of these kinds or only to one.

The `checkly` skill, part of the Checkly plugin in the Claude marketplace, is meant for a range of check types. Its description says to use it when working with API Checks, Browser Checks, URL Monitors, ICMP Monitors, Playwright Check Suites and Heartbeat Monitors, among other items. Every kind in Joaquín's set appears on that list, so the same skill applies to each. It handles setting up, creating, testing and managing those checks using the Checkly CLI, Checkly's command-line tool, and the plugin is listed at claude.com/marketplace/plugins/checkly.